After a server-side fallback in the middle of a Claude Messages API stream, the serving model's entries for the `input_transformations` array are found in the final `message_delta` event. That is the array's second appearance; the first is on the `Message` object in `message_start`, at the beginning of the stream. This is beta behavior, and the header that enables it is `thinking-binding-controls-2026-08-01`.